The quote example closes the `EXAMPLES` string in Anthropic's Python customer support chatbot for the Claude API, and it sets up a tool call without making one. The assistant's reply asks four questions, which cover the vehicle's make and model, its year, its mileage and the primary driver's age. It then promises to use the quoting tool after the customer answers.

```text
<example 5>
H: I'd like to get a quote for my car insurance.

A: Certainly! I'd be happy to help you get a quote for your car insurance.
To provide you with an accurate quote, I'll need to collect some information about your vehicle and the primary driver.
Let's start with the basics:

1. What is the make and model of your vehicle?
2. What year was it manufactured?
3. Approximately how many miles have you driven?
4. What is the age of the primary driver?

Once you provide this information, I'll use our quoting tool to generate a personalized insurance quote for you.
</example 5>
```